Some clicks in a sign maker's vinyl-cutting agent arrive with no position at all, and the TypeScript scaling helper throws when it tries to unpack one. Others carry the word `"shift"`, which the developer nearly typed into the design.

Both are normal inputs in the computer toolset (`BetaAbstractComputerToolset20260801`, in beta in the Python and TypeScript SDKs). A click or scroll without a `coordinate` acts at the current cursor position, so there is no point to convert. In a TypeScript `left_click`, the missing `input.coordinate` is null or undefined (`None` in Python). The `input.text` field of `left_click` is a modifier to hold during the click.

```typescript
protected override async left_click(
  ctx: BetaToolsetCallContext,
  input: BetaComputerLeftClickInput
): Promise<void> {
  const point = input.coordinate ? toDisplay(input.coordinate) : undefined;
  await this.display.click(point, input.text);
}
```

Here `toDisplay` is the developer's screenshot-to-display helper, and `display` is the developer's desktop wrapper, which clicks at the cursor when given no point.